**My understanding is that the campaign guardrail in the commerce-agents marketing skill is a budget cap. Correct? What does Claude offer if I run into it?**

That is correct. In anthropics/commerce-agents, the merchant agent's marketing-campaigns skill names its guardrail as the deployment's campaign budget cap, so the limit belongs to the deployment that runs the agent. The skill also specifies the alternative for Claude to offer, which is the same send at the cap. An operator whose requested send is over the limit is offered that send with its budget set at the capped amount.